**A managed settings file can require the Claude Code sign-in**

A managed settings file on a developer's computer applies to every Claude Code session there, and that is why requiring the organization sign-in depends on one. Enterprise Admin Console settings work differently: they apply only while the developer is signed in, and a sign-in lasts up to about a month. With no file present, a developer can sign in to another organization or skip signing in. The file that requires the sign-in has a cost, since it also stops Claude Desktop from working on that computer.